Before Monday's kickoff, Oleksandr, a systems administrator at a logistics firm, must hand developers the software version, credentials and permissions for a program that will join the company's Zoom calls from a Linux machine.

The Meeting SDK Bot (Linux) guide in the partner-built Zoom plugin for Claude lists them as prerequisites:

- Zoom Meeting SDK v5.15+ (Linux).
- Meeting SDK JWT credentials, meaning an SDK Key and Secret.
- A Server-to-Server OAuth app or an OAuth app, for REST API access.
- The REST API scopes `meeting:read` and `user:read`.
- Optionally the scope `meeting:write`, if the bot triggers meetings.

The list covers both sides of the bot, which calls the REST API before joining and uses the Meeting SDK to join. The firm's bot will only attend meetings that people have scheduled, so Oleksandr can omit `meeting:write`. The guide also lists the Raw Data entitlement, enabled in account settings.